**I always use `--reuse-values` on helm upgrade so I only pass what changed. Fine for the MCP tunnel chart too?**

Avoid it here. With the Anthropic Helm chart for Claude Platform MCP tunnels (research preview), the risk is in how Helm deep-merges values: a route that you deleted can remain in place, with no error to tell you. Keep a `values.yaml` that holds your entire configuration and pass that file on each upgrade:

```bash
helm upgrade mcp-tunnel \
  oci://us-docker.pkg.dev/anthropic-public-registry/charts/mcp-tunnel \
  --version 2.1.0 \
  -n mcp-tunnel \
  -f values.yaml
```

To drop a route, remove its key from `gateway.config.routes` in that complete file and upgrade without `--reuse-values`.